Overnight, a language-flashcard app started failing in bursts. The backend developer wants two answers without waking the account owner: in which minutes were requests rejected, and what did the traffic cost? His account in the Claude Console has the Developer role.

Both answers are in the Console. On May 22, 2025, the Usage page gained minute-level and hour-level granularity, along with 429 error rates. A 429 is the Claude API's `rate_limit_error`, so he can match those rates to the failure bursts.

For spending, he opens the Cost page. The Developer role received access to it on June 23, 2025. Before that date, the role could open the Usage page but not the Cost page, so a team runbook that calls cost data off-limits to developers may predate the change.